**Multimodel strategies on Claude Platform**

Choosing a Claude model is often framed as picking one name from a list, but an application can also use two models together. A multimodel strategy pairs a lower-cost model with a frontier model, meaning a model at the high end of capability, instead of sending all the work to a single Claude model.

The motive is cost. A multimodel design arranges for the lower-cost model to process the majority of tokens. Most of the tokens are then billed at the lower rate, and only the remainder are billed at the frontier model's rate.

Two arrangements are common, and each is named after the roles that the models play:

- **Executor-advisor.** The executor is the model carrying out the task. When it reaches a hard decision, it escalates that decision to an advisor model.
- **Orchestrator-worker.** The orchestrator is the model that hands out the work. It delegates bulk work to worker models that cost less.

Both arrangements share the same economic goal, so the way to tell them apart is to look at what passes from one model to the other. In the first, a difficult judgment is handed off to the advisor. In the second, volume is handed off to the cheaper workers.